A production planner is behind schedule and, before seeing any numbers, tells Claude to "pick the cheapest" of the machining quotes. Under the supplier-quote-request skill of Claude for Manufacturing, that instruction does not settle anything. A sourcing decision is recorded only when the buyer states it, after the comparison was on screen, naming a supplier that appears on it. "Go with Example Finishing at both breaks." is the kind of statement that qualifies. Generic continuation does not: "go ahead", "do what you think", and "pick the cheapest" said before any comparison was shown. The skill tells Claude to answer those with the comparison and the next-step question, "Pursue <supplier>, look into the alternatives, or ask the suppliers to clarify?" The planner then has the bids in view, and the buyer can name a supplier.